The platform's own key or bucket in Enterprise Frontier Safeguards (EFS) affects, when it fails, every customer whose traffic uses it. The platform is the business that serves those customers with Claude. A key or bucket held by one customer has a narrower reach: its failure usually affects only that customer. The word "usually" matters here, since the limit to one customer is the typical outcome and isn't stated as certain.